Claude Security works with repositories hosted on a GitHub Enterprise Server (GHES) instance. It is in public beta, it is offered for Enterprise plans, and it is reached at claude.ai/security. The plan condition is narrower than the one for GHES support in Claude Code as a whole, which covers both Team and Enterprise plans.